**Creating a Workspace from a script**

Each time a product team launches, Sofia wants her onboarding script to set up its Workspace with a color and labels already in place. The Claude API's Create Workspace endpoint, `POST /v1/organizations/workspaces`, does this in one call:

```bash
curl https://api.anthropic.com/v1/organizations/workspaces \
    -H 'Content-Type: application/json' \
    -H 'anthropic-version: 2026-10-21' \
    -H "Authorization: Bearer $ANTHROPIC_API_KEY" \
    -d '{
          "name": "Workspace Name",
          "display_color": "#6C5BB9",
          "external_key_id": "ekey_01SDCCSbTxrXDpWc1phhtcfK",
          "tags": {
            "env": "prod",
            "team": "platform"
          },
          "user_profile_id": "uprof_01SDCCSbTxrXDpWc1phhtcfK"
        }'
```

Only `name` is required, at 1 to 255 characters. `display_color` is the hex color shown in the Anthropic Console, and tag keys may not begin with `anthropic`. Two optional fields are permanent. `external_key_id` needs customer-managed encryption keys (CMEK) enabled for the organization and cannot be detached or replaced. `user_profile_id` can't be replaced or removed, and every inference request through the Workspace must then name that profile. Sofia leaves both out unless a team needs them.